`max_tokens`, as the stop reason of a streamed Claude API response, signals that a tool parameter may have been cut off midway. With fine-grained tool streaming, where tool input reaches the client without server-side buffering or JSON validation, such a cutoff is one way to be left with incomplete JSON. A client should check the stop reason and guard the parse of the accumulated input.